**To be safe, my Java loop for Claude Managed Agents fires an allow/deny event after every single tool use it sees. Overkill?**

Yes. Send a confirmation only when the tool-use event's evaluated permission is `ASK`, meaning the call paused for your decision. Guard it like this in the Anthropic Java SDK:

```java
var ask = Optional.of(BetaManagedAgentsAgentEvaluatedPermission.ASK);

// inside the stream loop
if (event.isAgentToolUse()) {
    var call = event.asAgentToolUse();
    if (call.evaluatedPermission().equals(ask)) confirm.accept(call.id(), approve(event));
}
```

Two names there are yours to define. `confirm` is a `BiConsumer<String, Boolean>` that sends a `BetaManagedAgentsUserToolConfirmationEventParams` event for the given call ID. `approve` is your own function returning the verdict: it can ask a person or apply a rule, and it should deny when the run is unattended.